# Migration checklist: moving a tool set to programmatic tool calling

Before adding `code_execution_20260120` to a tool's `allowed_callers` list, run through the checks below. That list names who may invoke a tool: `"direct"` means a regular tool call by Claude, and a code execution version means a call from code that Claude runs in the code execution container. The second route is programmatic tool calling. It is stable on the Claude API, Claude Platform on AWS, Claude Models on Google Cloud (Anthropic managed) and Microsoft Foundry (hosted on Anthropic).

1. **Is the code execution tool present?** The request needs version `code_execution_20260120` or later. Claude Haiku 4.5 accepts those versions but does not support programmatic calling.
2. **Does the tool set `strict: true`?** Structured outputs on a tool are unsupported with programmatic calling.
3. **Does the request set `disable_parallel_tool_use: true`?** That setting is unsupported too.
4. **Does `tool_choice` name the tool?** There is no way to force a programmatic call to a specific tool through `tool_choice`. Naming a tool that lacks `"direct"` in `allowed_callers` produces an HTTP 400 `invalid_request_error`. Either add `"direct"` to the list, or take the tool out of `tool_choice` so that Claude calls it from code.
5. **Does the `input_schema` contain a recursive `$ref`?** A custom tool with a reference cycle, such as a schema that points to itself, cannot be enabled for programmatic calling. The request fails with `400 invalid_request_error`, and the message includes `Circular $ref detected`. Direct tool calling accepts the identical schema.

A tool that fails check 5 does not block the migration. Leave out its `allowed_callers` field, or set the field to `["direct"]`, and enable the other tools in the same request for programmatic calling.